**Why an investment tip passes one Claude moderation check and fails another**

"It is a great time to invest in gold!" gets two different verdicts from `claude-haiku-4-5-20251001` in Anthropic's Claude API moderation examples. When the prompt supplies only category names, as the Python function `moderate_message` does, no violation is found. When the prompt explains that financial, medical or legal advice is unsafe, and that financial advice covers guidance on investments, stocks, bonds or any financial planning, the comment is flagged. That explanation is the definition attached to the `Specialized Advice` category in the definitions-based function, `moderate_message_with_definitions`.